**`Failed to write to <name>'s inbox`**

Claude Code returns this error when it can't write a message to the mailbox file of a teammate in an agent team. It lands in the sending agent's tool result, with no banner in your terminal, and its wording tells Claude to try again. Before v2.1.224, Claude Code reported the message as sent even if the write had failed. For a teammate named researcher, it reads:

```text
Failed to write to researcher's inbox — nothing was sent. Try again, or message the lead.
```